`Ctrl+L` in Claude Code forces a full redraw of the terminal and keeps both the input and the conversation history. It is the recovery key for a display that has become garbled or partially blank. `Ctrl+Z` suspends the Claude Code process to your shell and is available on Unix only. To resume the suspended session, run this in the shell:

```
fg
```